# Worked Example: A First Session with the Kubernetes MCP Server

A developer has added the Kubernetes MCP Server, a Claude marketplace plugin that manages Kubernetes clusters through the kubectl command-line tool. She wants to confirm that it works and then deploy a YAML manifest.

**Finding the cluster.** Her kubeconfig file sits at `~/.kube/config`, which is where the server looks by default. The server then connects automatically to whichever kubectl context is current.

**Testing the link.** The plugin's listing suggests two checks: asking Claude to list pods, or asking it to create a test deployment. She asks Claude to list her pods and receives an error.

**Diagnosing the error.** For this situation the listing advises opening a standard terminal and running:

```
kubectl get pods
```

The purpose of the command is to show whether she can reach the cluster without credentials issues.

**Matching tasks to tools.** Once the connection works, each of her jobs corresponds to a tool in the server's unified kubectl API. Her manifest is applied with `kubectl_apply`. Resources are retrieved or listed with `kubectl_get` and described with `kubectl_describe`. Logs come from `kubectl_logs`. New resources can be made with `kubectl_create`, and `kubectl_delete` removes resources she no longer wants.

**Working with Helm charts.** If she later turns to Helm charts, the server has three tools named for them: `install_helm_chart`, `upgrade_helm_chart` and `uninstall_helm_chart`.